**Worked example: counting what a team finished with Claude Code**

Suppose a platform engineer reviews four items from one week, using the measurement approach Anthropic recommends for Claude Code on Google Cloud.

1. *A typo fix, merged.* In a raw count this is one pull request (PR).
2. *A feature release, merged.* It is also one PR. Because the two look identical in a total, Anthropic advises counting merged PRs of a defined class. Labels such as hotfix or feature release, the ticket ID and whether Claude was involved make the right PRs easy to find.
3. *A PR that Claude Code created and nobody merged.* Claude Code's PR metric includes it, since that metric counts PRs created and not what eventually merges. Claude opens the PR, and a person decides whether it ships. The engineer correlates telemetry with GitHub or GitLab and the ticket tracker, which remain the record of what shipped.
4. *An incident that an SRE troubleshot with Claude Code.* No PR results. An incident closed at its root cause is still a unit of work, as a service cutover would be, and the same rule applies: count one finished thing, where it lands. Logged user prompts help reveal such sessions, but Claude Code does not log prompts automatically because their content is potentially sensitive, so the organization has to opt in.

With units defined, the engineer applies Anthropic's starting impact metrics, which it calls directional reference points and not rules. Time covers PR cycle time from open to merge and code review turnaround. Effort covers review iterations, comments and rework per PR. Volume covers PRs per engineer, deployment frequency and named bodies of work shipped with freed capacity.

Claude Code's OpenTelemetry metrics supply the tool's side: suggestion accept rate, lines modified, commits, PRs created, cost per unit of output and PRs per user.